**The five-minute limit on plugin server sign-in**

Five minutes is how long the `claude://` link has to reach Claude Desktop on 3P (third-party) during sign-in to a remote MCP server from a plugin. The link can fail to arrive because the browser never opens it, whether the user withholds permission to open Claude Desktop or a browser policy blocks such links. Other causes are possible too. Once the time runs out, the user sees "Sign-in for `<server-name>` timed out."